`CLAUDE.md` is a markdown file that you place in the root of your project, and Claude Code reads it at the start of every session. It is where you set coding standards, architecture decisions, preferred libraries, and review checklists. A repository that already contains an `AGENTS.md` file written for other coding agents has an alternative: Claude Code can read `AGENTS.md` in place of a `CLAUDE.md`.